**Q: I come from film and habitually write shot directions like "slowly zooms in". Any reason not to do that with Seedance 2.0 R2V?**

There is. The QuickDesign skill warns that camera-motion verbs cause defects in Seedance 2.0 Reference-to-Video, and it names "slowly zooms in", "pans across" and "static hold" as phrases to avoid. Its explanation is that the model already produces natural micro-motion by itself, such as breathing, gestures and head turns, and explicit verbs override that with motion that feels mechanical. If you need a wider or closer framing for a segment, the skill allows stating the framing change in words or supplying a reference edited for that segment.